**Deadlines and order of work in the end-customer ZDR check**

Two questions shape a project plan for offering zero data retention (ZDR) through Claude Platform: what has to happen, and by when. Here "end customers" means the customers of the platform's own product.

**Which process applies**

Some platforms are told by Anthropic that their end customers apply to Anthropic directly. Those platforms follow the separate process named "Let end customers apply for zero data retention", and the plan below isn't theirs. For everyone else, the starting point depends on written approval. A platform whose own eligibility criteria Anthropic hasn't approved in writing gets Anthropic's eligibility list.

**The three stages**

1. Check the end customers against Anthropic's criteria.
2. Separate the traffic of eligible end customers from other traffic.
3. Mark the eligible end customers, which comes after user profiles are created. A profile is needed for each end customer that gets marked.

**The default deadline**

The check covers certain models only. On those models the steps have to be finished before a given end customer is offered ZDR. End customers who turn out not to be eligible are served with standard data retention on those models.

**The exception**

Anthropic may give a platform a later date for a specific model. The steps for that model are then due by that date. Suppose a platform uses two covered models and has a later date for only one. The other model keeps the default deadline. The later date also doesn't necessarily postpone the Platform Zero Data Retention terms, which the platform might need to accept before that date arrives.